**The same switch in three languages**

A bus operator is porting its timetable agent's worker from Python to Go. The old loop claims an item, updates a depot dashboard, and passes the item on for handling. One line in it disables a signal, and the developer needs the Go spelling and the reason for it.

The loop uses the work poller for self-hosted Claude Managed Agents environments (beta), which by default posts a stop signal for each work item after the loop body finishes. This loop calls `EnvironmentWorker`'s `handle_item()` (TypeScript: `handleItem()`; Go: `HandleItem()`), which handles one already claimed item and posts the stop itself. The poller's automatic stop should therefore be off:

- Python: `auto_stop=False`
- TypeScript: `autoStop` set to `false`
- Go: `AutoStop` set to `param.NewOpt(false)`

The Go port needs the third form, with the value wrapped in `param.NewOpt`.